Changing only the model ID can turn requests that work today into 400 errors on Claude Opus 5.6, and a development environment lets you find those errors before real users do. Testing there ahead of the production switch is the closing item of the Claude Opus 5.6 migration checklist, and no starting model is exempt from it. If you send large volumes through the Claude API, add one more precaution from the same checklist: shift that heavy traffic over gradually.